**Linux workstations that upgrade despite the setting**

A university lab manager switched off updating for Claude across all machines, yet several Linux workstations are running a newer version than the one she handed out.

The update came through `apt` rather than through the app. Installing the standard `claude-desktop` package on Linux adds Anthropic's apt repository. After that, `apt upgrade` installs new Claude Desktop versions from `downloads.claude.ai`, and so do unattended upgrades on devices that have them turned on. This happens whatever the value of `disableAutoUpdates`, the managed-configuration key in Claude Desktop on third-party (3P) that stops the app's own update checks.

The offline package for Linux doesn't add the repository, but a device that had the standard package earlier needs that repository removed. On such a device, she adds `CLAUDE_DESKTOP_ADD_REPO=false` to `/etc/default/claude-desktop` and deletes `claude-desktop.list` and `claude-desktop-updates.sources` from `/etc/apt/sources.list.d/`, if they exist.